A request with a schema passed validation and named backup models, yet the Claude API sent back the refusal. One explanation is that the schema couldn't be enforced on a backup, which ends the chain there and rules out the entries after it. If a backup does take over mid-stream, the declined model's partial JSON may sit before the `fallback` block, and the usable output is in the final `text` block. Both cases arise when structured outputs meet `fallbacks` in the server-side fallback beta.